**Why a self-hosted Claude Code session can end mid-task**

A Claude Code cloud session on your own infrastructure can stop partway through its work if its container runs up against the memory ceiling, because the kernel responds by killing processes in that container. Claude Code's system requirements list a 4 GB minimum, and the suggested starting allowance for a single session satisfies it: 4 GiB requested and 4 GiB as the cap. Matching the two numbers lets the scheduler count all of the container's memory. These are the memory request and limit of the self-hosted runner's container, in self-hosted environments (public beta, Team and Enterprise plans).